Priya, a backend developer, wants Claude to read a status page that her team protects with an API token. She pastes the token into the chat and asks Claude to send it as an authorization header when it opens the page.

Web Fetch, the built-in Claude Desktop tool that retrieves the contents of a specific URL, can't do that. In Claude Desktop on third-party (3P), Web Fetch in the Claude tab runs in the Claude Desktop main process on Priya's own device. The model supplies only the target URL. It cannot set headers, a request body, or credentials, so the token can't go out as a header. The tool suits pages that a plain address is enough to open.

If Priya looks for these requests in her server logs, each one carries the app's own browser-style `User-Agent` header, which includes `Claude/<app version>`.